**Q: My personal Pro account shows Your library in Claude Desktop, but my company's Team account and my phone still say Artifacts. That's expected, right?**

Yes, that matches the availability announced in the Claude changelog on December 14, 2026. Your library, the sidebar row that keeps chats and artifacts together, is available on the individual plans (Free, Pro, Max, and Ultra) on the web and Claude Desktop. Team and Enterprise plans keep the Artifacts row, and the mobile apps keep it too. A Pro account in Claude Desktop therefore meets both the plan and platform conditions. The Team account falls outside the listed plans, and the mobile app falls outside the listed platforms.